A logistics company's IT director, Marta Oyelaran, is planning her team's work for late 2026. Her company is on Claude Enterprise, and she wants to know whether Anthropic offers a single place to review how Claude is configured, and whether it has been released yet.

It has, as a beta. On November 5, 2026, Anthropic made the security center available in beta for Claude Enterprise. The security center is a new page in Organization settings that compares an organization's Claude settings with Anthropic's recommendations. Because Marta's company has an Enterprise account, it has the account type that the release names. To see the page, one of the company's Owners or its Primary Owner opens Organization settings and goes to the security center. In her plan, Marta records the page's status as beta.